**Which Managed Agents sample shows an approve/reject prompt for shell commands, and how is it put together?**

That is the assistant-ui quickstart, found at `managed-agents/assistant-ui` in the `anthropics/claude-quickstarts` GitHub repository. It is a spreadsheet analyst running on Claude Managed Agents (beta), with a chat assembled from assistant-ui primitives. Each bash command shows an inline Allow/Deny gate before it runs.

Two other design choices shape the app. The thread list consists of sessions, which are the running agent instances. A single reducer converts the session event log (the messages exchanged between the application and the agent) into chat messages and tool cards. The managed session itself runs the agent loop server-side, and assistant-ui renders what the session streams.